Halfway through grading a batch of job-posting rewrites, one Claude API request came back with a 429, the rate-limit status. The recruiter-tool team's script wrapped every call in a loop that tried again immediately and without limit, and the whole batch ended up torn down.

A zero-delay retry loop is dangerous in an eval runner for two reasons: under rate limits it multiplies cost invisibly, and it can turn one transient 429 into a torn-down batch. The runner should treat 429 and overloaded errors with jittered backoff, which means waiting between attempts and adding a random amount to each wait. It should also cap the number of attempts. The retry count gets recorded with the attempt, and a case that still hits an API error after its retries is logged in the `errors.jsonl` sidecar rather than graded as a bad rewrite.